**The transparency problem that citations solve**

Citations, a feature of the Claude API, creates a clear trail from Claude's response back to the source material you supplied. That trail fixes a transparency problem. When it is missing, users may assume that Claude is simply drawing on its training data. They have no way to verify the answer, and they cannot tell that Claude is actually working from a specific document that was provided in the request.